**`wrong_workspace`, `wrong_organization` and token scope**

`wrong_workspace` and `wrong_organization` report that a fallback credit token was presented outside its scope. In this beta, a Claude refusal can return a token that a retry on another model redeems for a caching credit. That token is valid for the organization and workspace that received the refusal, both on the Claude API and on Microsoft Foundry. Presenting it elsewhere yields a 400 error or one of those two reasons. A third reason, `wrong_platform`, also means the token was issued somewhere else. In each case, send the retry from where the refusal came.